`examples[].results` is the part of the hillclimb state (schema v2) that holds each eval example's results, keyed by variant id. The hillclimb report UI computes every aggregate from it at render time. As a result, a figure displayed as `% (n/N)` always agrees with the rows listed on screen, and the agreement holds when a split filter or tag filter is applied.

```ts
results: { [variant_id]: RepResult[] }
```